Asked by a colleague to create by hand the identity for a coding agent deployment, an IT administrator at a publishing company reaches the step that says who may take on that identity and doesn't know what to enter. In the Long-Horizon Coding Agent demo, from the archived repository anthropics/riv2025-long-horizon-coding-agent-demo, this identity is the AgentCore execution IAM role. Its trust policy, the document naming who can assume the role, must allow the action `sts:AssumeRole` for the service principal `bedrock-agentcore.amazonaws.com`. LEARNINGS.md gives it as:

```json
{
  "Version": "2012-10-17",
  "Statement": [{
    "Effect": "Allow",
    "Principal": {"Service": "bedrock-agentcore.amazonaws.com"},
    "Action": "sts:AssumeRole"
  }]
}
```

The role is created manually between the two passes of the deployment, and the second `make deploy-infra` attaches the generated policies.